To save effort, the developer of a real-estate listing generator wrote a helper that stamps a faster-input flag onto every entry in the tool list. That list mixes the app's own `save_listing` function with Claude's web search, and it is shared with a nightly job that does not stream.

The flag, `eager_input_streaming`, has a narrower scope in the Claude API. It turns off input buffering for user-defined tools on streamed requests. On a non-streaming request it is ignored, so the nightly job gains nothing and should not set it. On server tools, among them `web_search`, `code_execution` and `mcp_toolset`, it is not a valid field at all.

The helper should add `eager_input_streaming: true` only to `save_listing`, only on the streamed path, and only if that client can handle invalid JSON, since unbuffered input is not validated.